**Dumped the response headers from a Claude call on Microsoft Foundry and can't find `anthropic-ratelimit-output-tokens-reset`. Is our proxy stripping it?**

Your proxy isn't needed to explain it, because Foundry doesn't send that header. Responses from Claude in Microsoft Foundry omit Anthropic's standard rate limit headers:

```text
anthropic-ratelimit-tokens-limit
anthropic-ratelimit-tokens-remaining
anthropic-ratelimit-tokens-reset
anthropic-ratelimit-input-tokens-limit
anthropic-ratelimit-input-tokens-remaining
anthropic-ratelimit-input-tokens-reset
anthropic-ratelimit-output-tokens-limit
anthropic-ratelimit-output-tokens-remaining
anthropic-ratelimit-output-tokens-reset
```

That covers the limit, remaining, and reset values for total, input, and output tokens. On Foundry, you manage rate limiting with Azure's monitoring tools instead; Azure Monitor, for example, tracks API usage and error rates. If you exceed the limit, the request fails with `429 Too Many Requests`, which your application should handle with exponential backoff and retries.